A technical writer has drafted a long list of options for her documentation-checking Claude Code plugin. She wonders how many she should offer, and what should happen for people who never create a configuration file.

The plugin-settings skill in the plugin-dev toolkit (anthropics/claude-plugins-official) advises two things: keep settings simple, and provide good defaults for when the `.claude/plugin-name.local.md` settings file doesn't exist. That file is user-managed and kept out of git. The skill's sample assigns fallback values when the file is missing:

```bash
if [[ ! -f "$STATE_FILE" ]]; then
  # Use defaults
  ENABLED=true
  MODE=standard
else
  # Read from file
  # ...
fi
```

`STATE_FILE` holds the settings path, for example `.claude/my-plugin.local.md`. In this sample, a project without the file gets the plugin enabled in `standard` mode, and a project that has the file gets its values read from it.